Claude Tag, a Slack-based AI agent, shortened investigation time for the wholesale platform team at Carvana, the online car retailer. Anthropic's case study reports that it reduced the time required to reach an answer by 65%. It did so by reviewing tickets, build history, and code that an engineer previously would have searched more manually.